# Design note: self-hosted Managed Agents on Claude Models on Google Cloud (Anthropic managed)

**Context.** Two teams want Claude Managed Agents (beta) to execute tools in containers that they operate, using `self_hosted` environments on Claude Models on Google Cloud (Anthropic managed). Neither team's worker should have access to the other team's workspaces. A worker is the process that claims items from an environment's work queue and runs the tool calls.

**Decision 1: build the worker in-house.** Self-hosted environments are supported on this platform, but the pre-built workers are not. Neither `ant beta:worker` nor the Python, TypeScript and Go SDK helpers can be used, so our worker calls the Environments Work endpoints directly.

**Decision 2: grant `roles/claude.user`.** The worker signs in with Google Cloud credentials, and environment keys generated in the Console do not work here. It needs `roles/claude.user` on the project. We considered `roles/claude.admin`, which would also function, and rejected it because it adds organization-level access beyond what the worker requires.

**Decision 3: one project per team.** The role applies to every workspace in the project. Placing both teams in one project with a workspace each would therefore let either worker reach both workspaces. Each team gets its own Google Cloud project, and as a consequence its own Anthropic organization.

**Decision 4: agents that use memory stores run in `cloud`.** Sessions on self-hosted environments do not support memory stores on this platform. Sessions on `cloud` environments, where Anthropic runs the container, attach them normally. Claude Platform on AWS has the same split and rejects a memory store on a self-hosted session at session create, so moving to that platform would not lift the restriction.